Mateus feeds Claude Code metrics from his company's Claude apps gateway into Prometheus. When someone changes teams during an open terminal session, every data point keeps showing the former team.

His OpenTelemetry Collector has `resource_to_telemetry_conversion` enabled in the Prometheus remote write exporter. With that option on, the exporter overwrites the `user.groups` value on each data point with the resource's value, and the resource keeps the old groups until Claude Code restarts.

The remedy is to remove `user.groups` from the resource before the data reaches that exporter, using a `resource` processor:

```yaml
processors:
  resource/drop-user-groups:
    attributes:
      - key: user.groups
        action: delete
```

The processor acts only in pipelines that list it, so Mateus adds `resource/drop-user-groups` to the `processors` of the metrics pipeline. From then on, each series takes its `user_groups` label from its own data point.